**Knowing what the user's company sells before judging an account**

Judging fit, ICP or positioning requires knowing what the user's company sells and to whom, while a plain lookup needs none of that. Claude's instructions give a fallback order for getting it: read `Me.company` for the name, domains and summary; when that comes back empty, search for the company as an Organization and then on the web; and as a last resort ask the user, no more than once per session. The Common Room plugin's `account-research` skill calls this information "company context" and has it loaded only when a step uses it.